**Q: How long does a Claude Tag identity token live, and what do `iat`, `nbf`, `exp`, and `jti` hold?**

The identity token that Claude Tag presents through Federated agent access lives for 10 minutes. Its `iat` claim records when it was issued, in seconds since the Unix epoch, and `exp` falls 10 minutes (600 seconds) after `iat`. The `nbf` claim is set 15 seconds before `iat`; that offset is current behavior and may change, and libraries check `nbf` automatically. The `jti` claim is a unique ID for the token. When you check `exp`, allow up to 60 seconds of clock skew. A gateway can see the same `jti` on many requests, so a repeat isn't a replay.